`accepted / (accepted + rejected)` is the formula for tool acceptance rate in Claude Code Analytics API data, applied to each tool type separately: `edit_tool`, `multi_edit_tool`, `write_tool`, and `notebook_edit_tool`. In Python, with `record` as one item from the response's `data` array:

```python
edit = record["tool_actions"]["edit_tool"]
rate = edit["accepted"] / (edit["accepted"] + edit["rejected"])
```

With 45 accepted and 5 rejected Edit tool proposals, `rate` is 0.9, or 90 percent.